**What the clangd-lsp Plugin Covers**

A language server is a program that supplies knowledge about a programming language to another tool. The clangd-lsp plugin connects Claude Code to one such server, clangd, which handles C and C++. With it, Claude Code gains three things: code intelligence, diagnostics and formatting. The plugin lives in the folder `plugins/clangd-lsp` of Anthropic's GitHub repository `anthropics/claude-plugins-official`. That repository's `/plugins` directory holds internal plugins developed and maintained by Anthropic.

Nine file extensions fall within the plugin's scope. They are `.c`, `.h`, `.cpp`, `.cc`, `.cxx`, `.hpp`, `.hxx`, `.C` and `.H`. The last two are written in uppercase and appear as separate entries alongside the lowercase `.c` and `.h`. A project containing files named `parser.c`, `parser.h`, `engine.cc` and `engine.hxx` would have all four of them on the supported list.

The plugin's README also explains how to install clangd itself on each operating system. For macOS, it uses Homebrew to install the `llvm` package and then extends PATH, the shell variable that lists the directories searched for commands:

```bash
brew install llvm
export PATH="/opt/homebrew/opt/llvm/bin:$PATH"
```

The first line installs the package, and the second places `/opt/homebrew/opt/llvm/bin` ahead of the existing PATH entries. For further reading, the README links to the clangd website at clangd.llvm.org and to its Getting Started Guide at clangd.llvm.org/installation.